Every Claude model is covered by "Model deprecations", the Claude Platform page at https://platform.claude.com/docs/en/about-claude/model-deprecations. It publishes each model's lifecycle status together with its retirement commitments. Claude Opus 5 shows what these values look like: its status is Active (legacy), and its retirement is set for not sooner than July 24, 2027. The model remains available, though developers should consider migrating to Claude Opus 5.6, the current Opus model.